A university library has two tool servers, one for catalog search and one for fines. Its reference agent should only search, yet the authorization server gives any recognized agent whatever it asks for.

Recognizing the agent is only part of accepting a workload authorization grant, the signed JWT that a self-hosted Claude Managed Agents deployment exchanges for an access token. The deployment's users choose the MCP server and the scope, so the authorization server makes two permission checks on each request. First, the agent can use the MCP server named in the `resource` parameter. Second, the agent can have what the `scope` parameter requests.

A request may omit `scope`. The check still runs, this time against the server's default: the agent must be allowed to have that default. With both checks, the library refuses the reference agent a token for the fines server.